**How to lay out a monthly P&L narrative, following the month-end-prep example**

The model for these steps is `reference/examples/pl-narrative.md`, a file in the month-end-prep skill of Anthropic's Small Business plugin (GitHub repository anthropics/knowledge-work-plugins). It demonstrates an owner-facing profit-and-loss (P&L) summary using a sample direct-to-consumer candle business, Cascade Candle Co., in March 2024.

1. **Write a bold headline.** State net income and its month-over-month change. The sample reports USD 4,150 net, up 34% from February.
2. **Cover revenue and its cause.** The sample attributes USD 18,400 almost entirely to the Spring Collection launch on March 8.
3. **Explain gross margin.** Say why it moved; here costlier beeswax took it from 62% to 60%.
4. **Summarize other expenses.** They were flat apart from Shopify fees, which rose proportionally with sales.
5. **End with a numbered watch list for the next month.**

The example asks that the watch list be specific and actionable, and gives "keep an eye on expenses" as the kind of generic advice to avoid. Its April list has three entries: whether the post-launch slowdown stabilizes or continues, locking in a beeswax rate if possible, and USD 2,800 in deposits from the Petal & Bloom wholesale order.

That third entry carries an accounting reminder. The order hasn't shipped, so the narrative tells the owner the deposits are not revenue until delivery, a point the example calls a common small-business blind spot.

The plugin's README cautions that it does not provide financial, tax, legal, or HR advice, and that outputs should be reviewed by the owner and, where appropriate, a qualified professional before use.